**Finding audience figures for a Claude directory plugin**

How many people viewed a plugin's listing, clicked install, and installed it? The Claude directory developer portal shows those counts under **Directory funnel** on the published plugin's **Usage** tab. What share of accounts runs each release? That is the **Versions** group. For installs, active accounts, and retention, including installs split by surface and by origin (the **Discover** tab, for example), the group to read is **Reach**.